A lab coordinator named Sofia has three threads going with Claude in one channel: equipment orders, a safety rota, and a grant draft. Claude also answered a top-level message in which nobody had mentioned it. She wants to understand which conversation she would affect if she reset something.

Claude Tag organizes this through sessions. Every thread Claude takes part in runs a session of its own, holding that one conversation, so Sofia's three threads are three sessions. Some channels have one more session, which belongs to the channel itself. Claude works from it at the channel's top level, outside any thread, and it is the one replying when Claude answers a top-level message no one mentioned it in.

Location decides the target: `@Claude !restart` in a thread replaces that thread's session, while at the top level it replaces the channel's session.